`wealth-projections` is one of the skills in the BlackRock Advisor Center plugin listed in the Claude marketplace. It explains modeled performance, projected wealth, methodology and advisory-fee treatment, and it also explains performance or projection requests that are unsupported. The listing says to use it when a user asks to show modeled performance or to project wealth.